A developer who hits a bug in the `anthropic` crate, has a question about it, or wants to suggest an improvement should open a GitHub issue. Issues for Anthropic's Rust SDK, which is in beta, are filed at https://github.com/anthropics/anthropic-sdk-rust/issues. That tracker belongs to the SDK's repository, named `anthropic-sdk-rust` under the `anthropics` account on GitHub.